**Q: Beyond the common session data, what extra input does each Claude Code hook event get, and can a prompt-based hook see it?**

The extra fields depend on the event. Anthropic's hook-development skill (plugin-dev toolkit) lists these additions to the JSON that hooks receive on stdin:

- PreToolUse and PostToolUse get `tool_name`, `tool_input`, and `tool_result`.
- UserPromptSubmit gets `user_prompt`.
- Stop and SubagentStop get `reason`.

A prompt-based hook, one that an LLM evaluates, can reach these fields through variables in its prompt text, such as `$TOOL_INPUT`, `$TOOL_RESULT`, and `$USER_PROMPT`. This example passes the tool's input into the prompt:

```json
{
  "type": "prompt",
  "prompt": "Evaluate if this tool use is appropriate: $TOOL_INPUT",
  "timeout": 30
}
```